**Recognizing a `"compliance_review_case"` object in the Claude API**

A JSON object whose `type` is `"compliance_review_case"` describes messages of an organization that Anthropic flagged for the organization's review. Next to `type` it carries three ID fields (`id`, `organization_id`, `workspace_id`), two timestamps (`created_at`, `updated_at`), two enforcement fields (`enforcement_action`, `enforcement_actions`), and also `policy_categories`, `status` and `transcripts`. This is the body of a 200 response from Get Review Case, the beta Claude API endpoint at `GET /v1/compliance/review/cases/{case_id}`.